**Decision guide: QuickNode tools for usage, billing and rate limits in Claude**

According to its Claude marketplace listing, the QuickNode connector lets users do the following from natural language: manage endpoints across 80+ chains and 135+ networks, monitor logs and usage, configure rate limits and security controls, and handle billing visibility. This guide matches common questions about monitoring, billing and rate limits to the tool whose name fits.

**When the goal is to see what is happening**

- For an endpoint's logs, look to `list-endpoint-logs`.
- If more detail on a log is wanted, the tool is `get-endpoint-log-details`.
- Questions about an endpoint's metrics point to `get-endpoint-metrics`.
- RPC usage has its own tool, `get-rpc-usage`.
- Billing visibility corresponds to `get-billing`.

**When the goal is to configure rate limits**

First decide whether the change concerns the endpoint's rate limits generally or a limit at the method level.

- For the endpoint's rate limits, the connector provides `update-endpoint-rate-limits`.
- To review method-level limits, choose `list-endpoint-method-rate-limits`.
- Adding one corresponds to `create-endpoint-method-rate-limit`.
- Changing one corresponds to `update-endpoint-method-rate-limit`.
- Removing one corresponds to `delete-endpoint-method-rate-limit`.

Two update tools have similar names. `update-endpoint-rate-limits` is plural and lacks the word "method," whereas `update-endpoint-method-rate-limit` is singular and includes it. Among the method-level tools, only the list tool ends in the plural "limits."